Kenji, a graduate researcher, adds a database tool to Claude Code from inside a sandboxed shell. `claude mcp add` replies that MCP server "example" was not saved to `/home/user/.claude.json`.

The message means the command didn't get his change into `~/.claude.json`. There are two usual explanations: other Claude Code processes held a lock on the file, or the file is read-only or protected by a sandbox. After `claude mcp remove`, the wording is `was not removed from` rather than `was not saved to`. For a server in `local` scope, the path is followed by `(local scope for /path/to/project)`.

Nothing else is running on Kenji's machine, so the sandbox is the likely cause. He can make the named file writable and repeat the same add command, or run that command outside the sandbox.